**The check-in that ends the merge step**

The check-in closes the merge step of Anthropic's single-agent-loop-kit. Claude reports the comparison table, every task that changed with its cause from the trace, any task whose route changed, anything it skipped, and its edits to the main agent's prompt. It recommends keep, fix, revert or more reps, with the reason, and gives the next worklist item's token estimate from `estimate.py`. It asks one question: "Keep it and go on to <next item>? keep and go on / keep and stop / fix / revert". The person decides, and the item is ticked in `PLAN.md` with the numbers and their decision.